A lab operations manager notices scientists exporting files from their Benchling workspace and pasting the contents into Claude by hand. He wants to write a short setup note so that Claude gets the data straight from the workspace instead.

The Benchling connector does this job: it lets Claude pull data directly from a Benchling workspace. His note needs only a few steps:

1. Open Claude. Benchling is a remote connector, so it works in Claude on the web.
2. Go to Customize → Connectors.
3. Connect Benchling and sign in with a Benchling account.

After the sign-in, Claude can access the scientist's electronic lab notebooks, experimental protocols, and study data. A scientist can then name two studies, such as ST042 and ST043, and ask Claude to summarize how their designs differ without exporting anything first.